`schema_enforcement_failed` is the `stop_reason` for output that never matches its schema; a streamed request can show the failure as an `error` event. On a message thread, the beta Claude Messages API feature (header `message-threads-2026-08-12`) that stores a conversation server-side, the API might not store such a response, although the SDK's thread helper can keep it. If you write your own thread loop with a schema or strict tools, omit the failed response from the history you maintain and open a new thread without it. Do this immediately rather than waiting for a continue request to return a 404.